Behind a new corporate proxy, a data engineer named Wen runs Claude Code with `--cloud` and the command fails. He wants to know whether to call the network team or fix his own shell.

The message tells him. From v2.1.296, when you start, resume or message a cloud session from your shell with a flag such as `--cloud` or `--teleport`, and the request for the organization's policy has failed, the error opens with `Cloud sessions aren't available:` and names the cause. Causes include a proxy that refused the request with HTTP 403, a server error, and credentials the API didn't accept.

Wen does what the named cause calls for, such as checking the proxy or unsetting the credential the message names, and then runs the command again.